A redundant-action audit is a review of a Claude app's prompt for instructions that make the model do work it does not need to do. The things to look for are lines that lead to duplicate lookups, re-deliberation or unneeded tool calls, with "verify twice" and "be maximally thorough" as measured examples. This audit comes before word trimming in a cost-reduction search, because cost scales with triggered actions while inert text is nearly free when cached.